Hana organizes a regional choir festival. The rehearsal schedule lives on a web page that member choirs link to from their own sites, and singers open it from a link in her emails. She wants those links to keep working without a login, yet she would rather the page not surface when someone has Claude search the web.

The noindex robots meta tag fits this case. It is a rule telling Anthropic's search partners not to index the content, so they do not send it to Anthropic in response to a web search query, and it will not appear in Claude outputs that use web search. It applies to all content types. The tag does not lock the page: other web pages can still link to it, and anyone with the link can visit directly. Hana adds noindex to the schedule, and her singers keep their access.